**Early start in the SDK tool runner**

Early start is an option of the tool runner, the helper in Anthropic's Python and TypeScript SDKs that runs the agentic loop. It applies to the browser and computer toolsets, both in beta. With it on, a toolset call can begin while Claude's response is still streaming; by default, a turn's calls wait until the response has ended. Once a call has begun, it can't be undone. If the response is then cut off, for example at `max_tokens`, or your loop exits early, the action takes place anyway and Claude never reads its result.